**Resetting Claude's replies in Slack without a `400`**

Wiping a customized participation setting by sending an empty value fails in exactly the channels where the reset is needed. With the Claude Tag API (in beta, limited to Claude Enterprise organizations), a Slack channel holding `mention_only` answers `400` to a `null` mode. Workspaces and channels with nothing stored accept the same `null` and stay as they were. The working reset writes the default mode explicitly, `{"type": "automatic"}`, under which Claude reads the channel and replies when it can help. The setting involved is `reply_mode`.